"Start Broad, Then Narrow" is a search strategy in the slack-search skill of the partner-built Slack plugin in the GitHub repository anthropics/knowledge-work-plugins. It has three steps. The first query is a simple keyword or a natural language question. If that returns too many results, the searcher adds filters such as `in:`, `from:` and date ranges. If it returns too few, the searcher removes filters and tries synonyms or related terms.